`SCREENSHOT_CDN_DOMAIN` is the environment variable to set in order to get S3 screenshots in Anthropic's archived riv2025-long-horizon-coding-agent-demo, an autonomous agent that builds full-stack applications from GitHub issues. The repository's LEARNINGS.md notes that screenshots are available when the agent generates a frontend. The same observability table lists two SSM parameters as another signal, `/claude-code/session-id` and `/claude-code/current-issue`, and says they work after the `ssm:PutParameter` permission has been added.